**Can a desktop driver restrict URLs or file paths through a policy option?**

It can't, because URL policies and file policies belong to Claude's browser toolset only, and so does the state report. A driver for the computer use tool is configured through a shorter list: `configs`, `confirm`, and `tool_configs`, the last of which is spelled `toolConfigs` in TypeScript. These are supplied in the same manner as on the browser class. The class that accepts them, in beta in the Python and TypeScript SDKs, is `BetaAbstractComputerToolset20260801`.